Dependencies, package manifests and tooling do not get added at the repository root when Anthropic staff create a new playground entry. Whatever the entry depends on goes in its folder instead, together with the instructions and the licensing notes that apply to it. The contributing guidelines call an entry built this way self-contained, and they require it of every entry in the GitHub repository anthropics/claude-code-playground.